**I turned on `drop_block` for Claude Sonnet 5.6 and my edit errors vanished. Can I leave it on for good, and how do I see what it removed?**

Treat it as a stopgap. With `prefix_mismatch_behavior: "drop_block"` (set under `thinking.block_binding`, with the `thinking-binding-controls-2026-08-01` beta header), the Messages API discards thinking blocks that fail the prefix check, meaning something before them in the conversation was edited. Losing those blocks can raise your output token count, so the lasting fix is an append-only conversation history.

To see what was removed, read the `input_transformations` array at the top level of the response, which lists the dropped blocks. The Java and PHP SDKs call it `inputTransformations`, and the C# and Go SDKs call it `InputTransformations`.